A university's IT director was named to lead the rollout of a new Claude Enterprise organization. Anthropic provided the organization and emailed him an invitation to become its Primary Owner, but the message arrived during a system migration and sat unread for five weeks.

That first invitation follows the same rule as other member invitations: it expires after 21 days. His has therefore lapsed. For the initial Primary Owner invitation to a new Enterprise organization, the remedy is to contact the account manager.

Anyone expecting to be invited as Primary Owner of a newly provided Claude Enterprise organization can avoid the delay by accepting within the 21-day window.